**Q: New to this. My admin says export is turned on for Claude Desktop on 3P. What do I click on the old computer?**

In Claude Desktop on third-party (3P), go to **Settings > Import & export** and click **Export…**. Select how far back to include sessions: **Last 30 days**, **Last 90 days** or **Everything**. Click **Export**, then choose where to save the zip file. Pick the range with care, because a design or slide deck made in a session that you leave out stays behind. Check the last screen, which lists what the export left out. The zip file isn't encrypted, so keep it private and copy it to the new device in a way that your organization allows.